**Writing a porting cheat sheet for my team: where does the beta flag go for Models calls in each Claude SDK on API version `2026-10-21`?**

It goes on the beta Models namespace, which offers the same list and retrieve methods and still sends the `anthropic-beta` header. The path depends on the language:

| SDK | Namespace to call |
|---|---|
| Python, TypeScript, Ruby | `client.beta.models` |
| C#, Go | `client.Beta.Models` |
| Java | `client.beta().models()` |
| PHP | `$client->beta->models` |

Add a note that the non-beta Models methods have dropped the option entirely. That means `betas` in Python, TypeScript, Ruby and PHP, `Betas` in C# and Go, and `.addBeta()` in Java. The beta methods also return `BetaModelInfo` instead of `ModelInfo`.